`Content-Type`, `x-api-key` and `anthropic-version` are the three headers on a raw HTTP request to the Claude Messages API. They take the values `application/json`, the API key (read in a shell from `$ANTHROPIC_API_KEY`) and `2026-10-21`, in that order. The request itself is addressed to `https://api.anthropic.com/v1/messages`.

```bash
curl https://api.anthropic.com/v1/messages \
  -H "Content-Type: application/json" \
  -H "x-api-key: $ANTHROPIC_API_KEY" \
  -H "anthropic-version: 2026-10-21" \
  -d '{"model":"claude-opus-5-6","max_tokens":16000,"messages":[{"role":"user","content":"Define entropy."}]}'
```